`client.organization.rate_limits.list()` in the Anthropic Python SDK returns a Claude organization's rate limit entries, and looping over the result fetches further pages automatically. With `group_type="batch"` it yields only batch limits. Each entry exposes `group.type`, `models`, and `limits`, whose items have `type` and `value`. Because `models` can be null, the code tests it before joining. The default client reads the Admin API key from `ANTHROPIC_API_KEY`.

```python
client = anthropic.Anthropic()

for entry in client.organization.rate_limits.list(group_type="batch"):
    models = f" ({', '.join(entry.models)})" if entry.models else ""
    print(f"{entry.group.type}{models}")
    for limit in entry.limits:
        print(f"  {limit.type}: {limit.value}")
```